# Which field names the target of a Claude Code revocation?

The Claude Compliance API activity `claude_code_credential_revoked`, returned by `GET /v1/compliance/activities`, reports that a runner pool key, agent proxy key, runner token or session token for Claude Code was revoked. Because the credential's value is never recorded, the target has to be read from identifier fields. All of these fields are optional and may be null. Choose the one that answers the question at hand.

- **Was a whole runner cut off?** Read `runner_id`, for example "ccrunner_01HX...". It is set when revocation targeted every credential delegated from that runner.
- **Was it a runner pool?** Read `runner_pool_id`, for example "ccpool_01HX...", which names the pool whose delegated credentials were all targeted.
- **Was it one session?** Read `session_id`, for example "cse_01HX...". Every credential delegated from that session was the target.
- **Was it an agent?** Read `agent_id`, for example "cagt_01HX...". Here the revocation targeted every session created by that agent identity.
- **Was it a person?** Read `user_id`, for example "user_01HX...". It appears when revocation targeted every Claude Code credential minted for that user.

The form of `user_id` is fixed. It is the user's tagged account ID, which is the only form that the revocation API accepts. An email address therefore never appears in the field, and the value can be joined against the account identifiers in other activities.

When the revocation named a credential by identifier, look at `jti` (the credential and its delegates were revoked) or `delegating_jti` (only the delegates were).